**Q: We run workloads in AWS GovCloud (US) and have another account in AWS China. An IAM role is an IAM role, so Claude Tag can sign in to those the same way, right?**

No. An AWS role connection in Claude Tag, which lets Claude sign in to an IAM role with a short-lived identity token, supports only accounts in the standard AWS partition. Roles in AWS GovCloud (US) and AWS China can't be connected. If you enter one of their ARNs in the **Connect an AWS role** dialog, the **Role ARN** field rejects it and shows "Enter a role ARN like `arn:aws:iam::123456789012:role/ClaudeTag`". To use this connection type, create the IAM identity provider and the role in a standard-partition account, where the role's ARN takes the form in that example.